Flipping the switch and leaving the page restricts nothing in a Claude Platform organization. The restriction to trusted IP ranges depends on clicking **Save** and confirming. Before that, the **IP allowlist** toggle must be on and your networks entered: click **Add entry**, type the addresses or ranges with commas between them, and press Enter. All of these controls for IP allowlisting (beta) are on the Security page of the Claude Console, platform.claude.com/settings/security.